Wei works with Claude Code connected to a JetBrains IDE. Each time Claude proposes a file change, a comparison opens in the editor and pulls his attention away from the terminal where he prefers to review and approve.

The global config key `diffTool` picks where Claude Code shows the diff of an `Edit` or `Write` change awaiting approval while a VS Code or JetBrains IDE is connected. The default, `"auto"`, opens it in the connected IDE's diff viewer. The other value, `"terminal"`, keeps the diff in the terminal.

Wei sets it in `~/.claude.json`, since `settings.json` is ignored for this key:

```json
{
  "diffTool": "terminal"
}
```

In `/config` the option is called **Diff tool**, and it is visible only while Claude Code is connected to a VS Code or JetBrains IDE.